The telemetry destinations API is a beta API on Claude Platform that works at the organization level. It offers create, list, update, delete and test requests, and these cover telemetry destinations and their workspaces. A destination is what gets added in order to set up OpenTelemetry API tracing, so this API is the programmatic way to manage that setup.